**Q: How deep do I have to dig in a streamed `web_fetch_tool_result` from the Claude Messages API to reach the actual page text?**

A: Follow `content`, then `content` again, then `source`, then `data`. The web fetch tool's result arrives as the `content_block` of a `content_block_start` event:

```json
{
  "type": "web_fetch_tool_result",
  "tool_use_id": "srvtoolu_xyz789",
  "content": {
    "type": "web_fetch_result",
    "url": "https://example.com/article",
    "content": {
      "type": "document",
      "source": {"type": "text", "media_type": "text/plain", "data": "Article content..."}
    }
  }
}
```

The outer `content` is a `web_fetch_result` object holding the fetched `url` and a nested `document`. This `source` shape applies to a text page; PDFs come back as base64-encoded data instead. The `tool_use_id` equals the `id` of the earlier `server_tool_use` block in which Claude requested the fetch, so you can use it to link the result to its call.